`client.files` is the stable SDK namespace of the Claude Files API, and calling it instead of `client.beta.files` drops the `files-api-2025-04-14` beta header. Keeping the beta namespace works for migration only on SDK releases that no longer send the header; earlier releases send it even when you pass no beta names.

| SDK | Call this | Instead of |
| --- | --- | --- |
| Python, TypeScript, Ruby | `client.files` | `client.beta.files` |
| C#, Go | `client.Files` | `client.Beta.Files` |
| Java, Rust | `client.files()` | `client.beta().files()` |
| PHP | `$client->files` | `$client->beta->files` |